**One code path forgot the `diagnostics` object**

Consider a service on the Claude API whose retry path builds requests separately and omits the `diagnostics` object. The next normal request points `previous_message_id` at that retry's response, and the server has no earlier request to compare against. The same outcome typically follows when the earlier call ran in a different workspace or happened too long ago. In such cases cache diagnostics, the opt-in comparison feature available on some platforms, makes no comparison and reports `previous_message_not_found`.